**I re-added the wait tool after a removal and the API still says `must leave the wait tool available after its last message`. What did I miss?**

Look for a second cause. In the Messages API, two mid-conversation tool changes can take the wait tool away, and each has its own fix:

- A `tool_removal` block withdrew it. Adding it back with a `tool_addition` block resolves this.
- A `tool_addition` block defined a custom tool named `wait`, which replaced it. Rename that tool wherever it is defined or called, or remove the block if Claude never called the tool.

A conversation with both changes needs both fixes, and references to `wait` won't work until the custom tool is renamed or its block removed.